**Handling up to 100 HubSpot records per call**

Up to 100 inputs can be archived, upserted, updated, created or read in one HubSpot CRM `POST` request. The outcome is decided for each input separately rather than for the call as a whole, which is why the response's `status` and `errors` have to be checked. The hubspot-api skill in Anthropic's claude-tag-plugins repository groups these five operations as the batch endpoints, found under `/crm/v3/objects/{type}/batch/`.

```
POST /crm/v3/objects/contacts/batch/update
```